**Can one sandbox see another's files?**

No: code Claude runs in one container is cut off from other containers and from the host machine, and it can touch files only within the workspace directory. As for where a container belongs, it follows the pattern of the Files API and is tied to the workspace the request was made in. These are the isolation and scoping rules of the Claude API code execution tool.